**Q: I assume Saga only logs changes when the agent remembers to write them down, and that there's no built-in backup. True?**

Neither assumption is correct. Saga — Project Tracker for AI Agents, an MCP server plugin in the Claude marketplace, keeps an activity log in which every mutation, meaning every change to the tracked data, is recorded automatically. The listing's wording is "Every mutation is automatically tracked." Backup is also a listed feature: Saga can import and export a full project as JSON. The listing names two purposes for this import and export capability, which are full project backup and migration.